A shift supervisor opens the morning report, sees machines in different colours, and asks what decides where good ends and poor begins. In the Claude for Manufacturing plugin, the colours of the morning report's floor view are set by an optional `OEE thresholds` line in the config profile, the plant setup file the skills read. The line can be shared across sites or written as an override for one site:

```markdown
- **OEE thresholds:** good at or above 75%, poor below 60% - confirmed by <name or role>, <date>
```

If her plant never added the line, the report uses those same figures as defaults, good at or above 75% and poor below 60%, and says they are not confirmed. Once the line is there, onboarding keeps it as it is when it rewrites the profile.